**What exactly am I promising with `stable_subject: true` on self-hosted Claude Managed Agents? We key users on an employee number claim.**

You are confirming two things about your identity provider: it never changes a person's value of that claim, and it never gives the value to someone else. If employee numbers get reissued to new hires, the second promise is false. The server doesn't check either one.

The field sits in the `auth.issuers` entry and defaults to `false`. It applies only when `subject_claim` names something other than `sub` or `oid`, as in your setup. Left at `false`, the agent tokens that the server issues omit the `actor_sub` and `actor_iss` claims. With `sub` or `oid` as the subject claim, `stable_subject` has no effect.